**Q: A coworker says prompt caching can't work for us because we pass `system` as ordinary text, and there's nowhere on a string to attach cache settings. Is she right?**

She is describing manual cache control, where the setting is a key on a content block and `system` has to be a list of blocks. Automatic prompt caching on the Claude API doesn't have that requirement. The setting is a top-level request parameter, so `system` stays a plain string. This Python SDK call caches the last cacheable block without any restructuring:

```python
import anthropic

client = anthropic.Anthropic()
response = client.messages.create(
    model="claude-opus-5-6",
    max_tokens=16000,
    cache_control={"type": "ephemeral"},
    system="You are an expert on this large document...",
    messages=[{"role": "user", "content": "Summarize the key points"}],
)
```

Keep that string byte-identical between calls, since caching matches on the request prefix.